`/post-meeting`, a skill in Anthropic's Claude for Financial Advisors plugin, starts from a meeting artifact or transcript. It produces a CRM note together with the action items and opportunities it heard, and it includes the link to a research piece where one is named. Everything is shown in one batch for the advisor's approval. The skill then writes what was approved and offers to file the record.